**In standup I told everyone my Claude API speedup was "totally safe, basically free," and our senior engineer winced. It's a tiny change! What should I have said?**

She winced because both words promise more than you've shown. Calling a latency change "free" or "safe" is a recognized failure mode in Claude API latency work: however small the edit, nothing can be called unable to change answers until an eval, your project's quality test, says so.

The accurate phrase is "least likely to change the answers", followed by what would check it. For example: "Of our options, this one is least likely to change the answers, and running the eval on the current and changed setups together will check that."